**Quick check before we self-host Claude Managed Agents: do we give up memory version history, and how would we see what the agent remembers?**

You give up nothing there. The files under `/mnt/memory/` in your sandbox are a working copy that the SDK's `EnvironmentWorker` downloads and syncs. The store held by Anthropic remains the source of truth. Memory versions, redaction, and viewing or editing memories in the Console therefore behave as they do for cloud sessions.

To watch memory activity during a session, read the event stream. The agent reads and writes memories with its normal file tools, so those operations appear as ordinary tool events alongside its other tool use.